**Q: Am I right that the server part of Deque's Axe Accessibility plugin runs locally? And what else do I get with it?**

Yes. The Claude marketplace listing for Axe Accessibility marks the Axe MCP Server as "Runs on your computer." Alongside that server, the plugin includes four skills, each with a description of when it should be used:

- mcp-audit, for requests like "audit accessibility"
- mcp-generate-instructions, for requests like "add axe instructions to my repo"
- mcp-setup, for requests like "set up Axe MCP"
- mcp-usage, for accessibility tasks when the server's analyze and remediate tools are available

That server plus those four skills is the full "What's included" list.